Retrieving a meeting from recruitment data in Claude uses `get_meeting_event`, and its transcript comes from `get_meeting_event_transcript`. For an account's structure, `list_custom_fields` lists custom fields and `list_departments` lists departments. Todos are created, completed and deleted with `create_todo`, `complete_todo` and `delete_todo`. Each of these tools is provided by the Teamtailor plugin in the Claude marketplace.